The night-shift supervisor notices that one job appears twice in yesterday's output, once for days and once for nights, and worries that the count was doubled. Under the claude-for-manufacturing plugin's consolidated dataset contract, it was not. The `production_output` tab has a grain, meaning what a single row stands for, of one row per work order per shift per production day, and it records qty good, qty scrap, shift and production day. A work order that runs on another shift therefore gets a separate, legitimate row. A duplicate is something narrower: two rows at the same grain, with the same work order, shift and production day. Those are classed as a duplicate key, which is class 8 of the dataset's eight mismatch classes.